A stored request isn't automatically a readable one. If Anthropic hasn't flagged a kept API request or response for your team's review, the only remaining way to read that copy is to connect a particular kind of storage. For organizations with beta Enterprise Frontier Safeguards access on Claude Models on Google Cloud (Anthropic managed), the storage to connect is called **Safety Case and Transcript storage**.